The owner of an event-ticketing support bot on Claude Fable 5.1 wants to hand a coding agent the repository on Friday and find the "rejected reasoning" errors fixed by Monday, with no check-ins.

The preserved-thinking migration workflow (`/claude-api preserved-thinking-migration`) is interactive by design. On Claude Fable 5.1, the Claude API compares each replayed `thinking` block with the system prompt, tools and messages as they were sent, and the workflow proves each break and each fix with the API's own response. That takes a capture of real request bodies, a test slice, and live replays against the API. Each needs the involvement or approval of the person who owns the harness, the code that assembles requests, and that applies to every live replay. The owner should plan to supply the capture, agree on the slice and approve the replays.